A front-end developer, Sofia, is designing the approval dialog for an editor that embeds Claude. She keeps a hand-written table that turns tool names into friendly sentences, and it needs a new row for every tool she meets.

The Python Agent SDK passes ready-made wording in `ToolPermissionContext`, the third argument of the `can_use_tool` permission callback. `title` is the full permission prompt sentence, such as `Claude wants to read foo.txt`, and should be the primary prompt text when it is present. `display_name` is a short noun phrase for the action, such as `Read file`, suitable for button labels. `description` is a human-readable subtitle. All three can be `None`, so she keeps a simple fallback.

```python
def dialog_text(tool_name, context):
    return {
        "heading": context.title or f"Allow {tool_name}?",
        "button": context.display_name or tool_name,
        "subtitle": context.description or "",
    }
```